**Q: Which groups of participants does the clinical-trial-protocol skill from Anthropic's life-sciences repository break results down by, and can those breakdowns confirm anything?**

They are not meant to confirm an effect. Section 9.4.7, Sub-Group Analyses, explores whether the treatment effect is consistent across participant subgroups, and the skill describes this work as hypothesis-generating, not confirmatory. The subgroups are pre-specified, meaning that the protocol names them in advance:

- age, <65 years vs ≥65 years
- sex
- race/ethnicity
- baseline disease severity
- disease-specific subgroups, for example biomarker status, disease stage or prior treatment

The list also leaves a placeholder for additional pre-specified subgroups relevant to the intervention and indication.